The PayPal MCP server (MCP stands for Model Context Protocol) is listed in the Claude marketplace with tools in eight areas: products, disputes, invoices, orders, refunds, transactions, shipment tracking and subscriptions. Each tool has a name that points to its area, as with `create_product` for products, `list_disputes` for disputes, `send_invoice` for invoices and `pay_order` for orders.